The founder of a recipe-generation app built on Claude wants to approve a spending ceiling before an engineer starts improving it against an eval. The engineer has quoted the price of a single eval run multiplied by the number of planned rounds, which leaves out the baseline and the repeated runs.

The total cost of an eval hill-climb covers the baseline plus every planned round:

`(N + 1) × R × $X`

N is the number of rounds, and the added 1 is the baseline. R is the reps, the number of times each case runs. $X is the cost of one pass at one rep. With 5 rounds, 3 reps and an illustrative $10 pass, the total is (5 + 1) × 3 × $10 = $180. The estimate also gets a rough allowance for per-round analysis turns, typically small relative to the eval itself.